**`MessageBatchCanceledResult` and `MessageBatchExpiredResult`**

These two Claude API objects describe Message Batch requests whose processing was not attempted. Each consists of a single field, `type`, set to `"canceled"` or `"expired"`, and that value states the reason. Neither object has a `message` field or an `error` field. Two such lines in a results file look like this:

```json
{"custom_id": "request-1", "result": {"type": "canceled"}}
{"custom_id": "request-2", "result": {"type": "expired"}}
```